**Worked example: a practice session with Impel's dealer roleplay agent**

Consider a rep at Impel, which sells AI solutions to automotive dealers and OEMs, who must learn a newly released product. Anthropic's case study describes both the old path and the new one.

Under the old path, the rep needed 3 to 6 months, sometimes more, to feel comfortable and called in solutions engineers or sales leaders along the way. Rehearsing with a small group of colleagues felt inauthentic, while rehearsing on live dealers risked real relationships. As SVP of Operations Britt DeJohn said, "People only really learn when they go and do the thing."

The new path runs through a roleplay agent built from Claude's analysis of over 150 thousand recorded Gong calls and all of Impel's Salesforce instance. Chief of Staff Benjy Kest said no team of even 20 humans could reasonably get through that much data in two months. The aim is to encode veteran reps' in-the-room judgment so others can practice hard conversations ahead of time.

1. The rep works in one of the agent's custom tracks, which run from sales through support.
2. The agent, which uses speech-to-text and text-to-speech, opens in character: "I've got about 30 minutes before I need to jump into a floor meeting, so let's make this count. I'm Derek".
3. The agent scores the session on objection handling, rapport, product knowledge and next steps.
4. The scorecard arrives as a direct message in Slack.

Ramp time now averages 1 month of structured roleplay and certification. DeJohn reported up to 20% fewer escalations in the first two months of a new product or feature rollout. In what the case study calls the past month, roughly 25% of go-to-market staff practiced voluntarily, beyond any certification requirement.